Session-scoped API calls from a `post-session` lifecycle hook need the session's access token, and a Claude Code self-hosted runner (public beta, Team and Enterprise plans) supplies it. One condition applies when a self-hosted Agent Proxy is in use: verifying the token, exchanging it, or sending it straight to the Anthropic API works only if the runner registers directly. The hook reads the token from `CLAUDE_CODE_SESSION_ACCESS_TOKEN`.